**Four mistaken assumptions about failed plugin uploads**

Developers who automate uploads to the Claude Plugins API can go wrong on these points when Create a plugin or Create a version fails with a `5xx` or returns no response.

**"`x-should-retry: false` means I must give up."** The value only cautions against repeating the request without a check. Both checks for a stored upload still apply: resending Create a plugin and interpreting the response, or listing versions after Create a version to see whether yours arrived.

**"The newest item must be mine."** Someone else may have uploaded in the meantime. A plugin or version belongs to you when its `created_by` is an `api_actor` and the `api_key_id` there is your key's. Any earlier upload made with the same key shows that ID. If several runs use the key or the ID is unknown, `release_notes` has to match too, and anything you cannot identify is treated as not yours.

**"I can compare release notes without reading a version."** The comparison uses a version's `release_notes`. When the object in question is a plugin, take its `latest_version_id`, read the version with that ID, and compare the notes found there with what you uploaded.

**"Stored means working."** An upload can be stored without the server having finished registering its skills with claude.ai, the step that makes them usable by members. No field reports whether registration completed. If your upload is present but members cannot use the plugin's skills, follow the troubleshooting procedure for `registration_pending`, even when the upload failed with a different error. It begins by ruling out the version's content scan and the plugin's installation settings, and the next step depends on whether the plugin is pinned.